A line-by-line comparison with the CloudFormation template belongs in your plan if you build the IAM roles for an Amazon S3 bucket with your own tooling. It should cover both the permissions and the trust policy of each role used for customer-owned storage in the Enterprise Frontier Safeguards beta. The Claude Console won't make that comparison for you, because neither part of a role is read by the **Connect storage** dialog's check, **Test setup**.